Subsection letters, volume/page numbers and paragraph numbers carry the highest fabrication risk among citations, according to the launch-review skill in the product-legal plugin of Anthropic's claude-for-legal repository. When cited from model knowledge, they should always be checked against a primary source, and they get the tag `[verify-pinpoint]`. A separate group of model-knowledge citations is real but should still be confirmed: case holdings, thresholds, effective dates, enforcement actions, agency guidance, specific implementing regulations and post-2023 amendments. The tag for that group is `[verify]`.